Aiko is a penetration tester who found a weakness that seems to come from the Model Context Protocol (MCP) specification itself rather than from any one library. She assumed that only code repositories accept confidential reports, so she began hunting for maintainers' personal email addresses.

That search is unnecessary. Private vulnerability reporting is enabled on the MCP specification repository and on every official MCP SDK and project repository. Aiko can therefore open a private advisory directly against the specification repository, just as she would for an SDK, using the address pattern `github.com/modelcontextprotocol/<repo>/security/advisories/new` with the affected repository's name in place of `<repo>`. She should keep the finding out of public issues, discussions and pull requests, which the project does not allow for security reports.